**Q: I'm new to this. After I install TypeScript LSP in Claude Code, I don't need to switch it on each time I open a JavaScript file, do I?**

Correct, you don't. Once the TypeScript LSP plugin is installed, it activates automatically whenever you are working with TypeScript or JavaScript files in Claude Code. Its language server, the program that analyzes your code, runs in the background and provides real-time code analysis while you work. From there you make requests to Claude in plain language, such as "find all references to this variable", and the plugin's navigation and error-checking features are available for those files.